**`anthropic-version` on List RBAC Role Permissions**

`anthropic-version` is an optional string header accepted by the Claude API's List RBAC Role Permissions endpoint, which returns the permissions an RBAC (role-based access control) Role grants. The example request for that endpoint sets the header to `2026-10-21`:

```bash
curl https://api.anthropic.com/v1/organizations/rbac_roles/$RBAC_ROLE_ID/permissions \
    -H 'anthropic-version: 2026-10-21' \
    -H "Authorization: Bearer $ANTHROPIC_API_KEY"
```

The endpoint is part of the RBAC Roles API, available to Claude Enterprise organizations only.